**A labmate told me the nf-core tools are mandatory before Nextflow will work with the nextflow-development skill. True? And what are they good for?**

Your labmate is mistaken. The installation guide for that skill, in Anthropic's bio-research plugin, lists the nf-core tools as optional. If you want them, one command installs them:

```bash
pip install nf-core
```

The guide points to three useful commands:

```bash
nf-core list                    # Available pipelines
nf-core launch rnaseq           # Interactive parameter selection
nf-core download rnaseq -r 3.14.0  # Download for offline use
```

With `nf-core list` you see which pipelines are available. `nf-core launch rnaseq` lets you choose parameters interactively, and `nf-core download rnaseq -r 3.14.0` fetches the rnaseq pipeline so it can be used offline.